Suppose a Claude Enterprise MCP tunnel runs on several installs and you want an Owner or Primary Owner to revoke one of its certificate authorities (CAs). Any install still using that CA would start failing requests immediately, so first find out which CA every install depends on. The check is to print the CA fingerprint, a 64-character hexadecimal SHA-256 value, for each install before making the request. Installs on a release older than 3.0.0 get this value from the Anthropic account team.